**Why a string comparison misses Claude Managed Agents events in Ruby**

If a Ruby event loop for a Managed Agents session (the `client.beta.sessions` API) never reaches its message branch, check the literal being matched. A test against the string `"agent.message"` fails because the Ruby SDK returns each event's `.type` as a Symbol. Adding a leading colon fixes it: `:"agent.message"`. Pattern matching with `case`/`in` uses the same Symbol literals, and an `else` lets unhandled event kinds pass.

```ruby
# stream comes from client.beta.sessions.events.stream_events(session.id)
stream.each do |event|
  case event.type
  in :"agent.message"   # Symbol, not "agent.message"
    puts "message event #{event.id}"
  else
    # other types are ignored
  end
end
```